While matching a printed menu to a slide deck, a freelance designer needs the exact color codes behind the deck's green, orange-yellow, reddish-brown and off-white look. The deck was styled with the Botanical Garden theme from the theme-factory skill in Anthropic's anthropics/skills GitHub repository, and guessing shades by eye would leave the two pieces mismatched.

Botanical Garden defines four colors, each with a hex code and a short description:

- Fern Green, `#4a7c59`, is a rich natural green.
- Marigold, `#f9a620`, is a bright floral accent.
- Terracotta, `#b7472a`, is an earthy warm tone.
- Cream, `#f5f3ed`, is for soft neutral backgrounds.

The designer enters these four values in the menu file. Cream `#f5f3ed` goes behind the content as the background, and Marigold `#f9a620` serves as the accent, as the theme describes them.